**Q: Is there a verbose mode for the Anthropic Java SDK that I can flip on without recompiling?**

Yes. Logging is controlled by an environment variable named `ANTHROPIC_LOG`, so you can set it in the shell or environment that launches your Java application and leave the code alone. Setting it to `info` enables logging:

```bash
export ANTHROPIC_LOG=info
```

When that isn't enough detail, use `debug`, which is the more verbose level:

```bash
export ANTHROPIC_LOG=debug
```

For the verbose mode you're asking about, `debug` is the value to pick, while `info` turns logging on with less output.